An agent built with an OpenAI SDK may insist on a tool call, either by demanding one with `"required"` or by pointing at a named function. Moved to Claude through Anthropic's OpenAI SDK compatibility layer, that request gets a 400 error on some models. Switching to `"auto"` is the remedy for those models. This restriction is why `tool_choice` counts as supported with limits rather than fully supported.